The five-step retrieval-augmented generation (RAG) implementation in the Claude Academy course "Building with the Claude API" chunks text, embeds the chunks, stores them in a vector store, embeds the user's question and searches for similar chunks. It works well for basic cases. There are scenarios, however, where it doesn't perform as expected, and the course goes on to explore improvements that make the system more robust and accurate.